# How to move a scheduled deployment off a retiring or retired model

This procedure applies to scheduled deployments in Claude Managed Agents (beta), which start agent sessions on a cron schedule.

## What happens if you wait

A retired model breaks a deployment when it is used in any of three places: the agent version that the deployment runs, that agent's advisor, or an agent that it lists. The next scheduled trigger then fails. It writes a deployment run, the record of one trigger attempt, with `error.type: "unknown_error"`, and the deployment is paused.

Claude Platform on AWS shows a different symptom. There the deployment remains active, and every scheduled trigger adds a `session_creation_rejected_error` run until steps 1 and 2 are both complete.

## Steps

1. **Change the agent.** Make the agent changes that take it off the retiring or retired model.
2. **Point the deployment at the latest agent version.** Editing the agent is not enough, because a deployment holds on to a single agent version through later edits. Update the deployment and send the same agent ID again in `agent`. The field is named `Agent` in the C# and Go SDKs.
3. **Unpause if needed.** A deployment that is paused stays that way until you unpause it.

In the Python SDK, where `agent_id` is the ID that the deployment already uses, steps 2 and 3 look like this:

```python
client.beta.deployments.update(deployment.id, agent=agent_id)
client.beta.deployments.unpause(deployment.id)
```

The order matters. Updating the deployment picks up whichever agent version is latest at that point, so the agent has to be fixed first.